# How to start and monitor a goal in Claude Code

The `/goal` command keeps Claude working, turn after turn, until a completion condition you supply is satisfied. A single command handles setting, checking and clearing; the argument you pass determines which one happens. Each session holds at most one active goal.

**1. Choose the permission mode.** Setting a goal leaves your permission mode as it was. For turns that run unattended, use auto mode. In Manual mode, Claude continues to ask before any tool call that your settings don't already allow, a test command for instance.

**2. Type the condition after the command.**

```text
/goal all tests in test/auth pass and the lint step is clean
```

A turn begins right away, and the condition serves as Claude's directive, so there is no follow-up prompt to send. If another goal was active, this one takes its place. The `◎ /goal active` indicator reports how long the goal has been running.

**3. Follow the verdicts.** After each turn a model called the evaluator checks the condition, and its verdict appears in the transcript. Press Ctrl+O to read the reasoning for a verdict.

**4. Ask for status.** Run the command without arguments:

```text
/goal
```

For an active goal you see the condition, the elapsed time, the number of turns evaluated, the current token spend and the evaluator's latest reason, which indicates what Claude is aiming at next. Turn count and reason are missing until the first evaluation has taken place.

**5. Stop early if needed.** Run `/goal clear` to remove the goal before it resolves.